**Q: After a dozen test calls I lose track of which tools I've tried. Do I need to keep my own notes when using the MCP Inspector?**

The MCP Inspector, the browser-based testing tool built into the Python MCP SDK, shows a history of your tool calls. That history makes it easy to see what you have already tested and to repeat an earlier operation. In version 1 of the inspector, it is displayed on the left side. That position describes the older layout; `mcp dev` now starts version 2, where several controls differ from version 1.